**Troubleshooting: a Claude Enterprise user management call does not go through**

*Symptom.* Some or all of your Admin API requests for members, invites, groups or custom roles fail against a Claude Enterprise (claude.ai) organization.

*Check the key type.* These endpoints require an Enterprise Admin API key. Claude Console organizations use a different Admin API key.

*Check the headers.* A cURL request carries the key in `x-api-key` and must also send `anthropic-version`. The SDK and the `ant` CLI add both on your behalf. In this example, `ANTHROPIC_VERSION` holds your API version:

```bash
curl "https://api.anthropic.com/v1/organizations/rbac_groups" \
  -H "x-api-key: $ANTHROPIC_API_KEY" \
  -H "anthropic-version: $ANTHROPIC_VERSION"
```

*Check the scope.* A scope is a permission on the key, and it has to match both the resource and the HTTP method.

| Request | Scope |
| --- | --- |
| Member or invite `GET` | `read:members` |
| Member or invite `POST`, `DELETE` | `write:members` |
| Custom-role reads | `read:members` is accepted |
| Group `GET` | `read:rbac_groups` |
| Group `POST`, `DELETE` | `write:rbac_groups` |

*Members list fine, groups don't.* The key probably has `read:members` without `read:rbac_groups`. Groups have their own pair of scopes.

*Listing invites works, sending one doesn't.* Creating an invite is a `POST` and withdrawing one is a `DELETE`, so both need `write:members`.

*Every read works, no write does.* The key may hold only `read:org_audit`. That scope opens all user management `GET` endpoints, covering members, invites, groups, group members and custom roles, but it is read-only. Writes need `write:members` or `write:rbac_groups`, according to the table.